An operations manager at a startup has a different money question each week: a new hire on Monday, a larger office on Thursday. He wants one reusable prompt that accepts any of these decisions and sends the number work to a specialist helper.

The `budget-impact` command, part of the chief of staff agent example in the anthropics/claude-cookbooks repository, handles both needs in its first instruction:

```
Use the financial-analyst subagent to analyze the budget impact of: $ARGUMENTS
```

A subagent is a helper agent that takes on a delegated task, and this line tells Claude to delegate to the one named financial-analyst. The `$ARGUMENTS` placeholder stands for the decision to be analyzed. Because no particular decision is written into the line, the same command serves the hiring question and the office question alike.